**I was going to set `dispatcher.retentionDays` to 1 to save on disks in our self-hosted Claude Managed Agents cluster. Worst case, the session re-clones its repo and carries on, no?**

The repositories do come back as new clones, but nothing else does. After the dispatcher deletes a stopped session's volume, the next sandbox for that session starts without the session's files in `/workspace`, including anything the agent wrote there.

Size the value from two numbers: the longest a session waits for a message, and your longest outage. Add them and pick more days than the sum. If users sometimes go quiet for 10 days and you've had a 2-day outage, choose more than 12. A value of 1 in `cma-values.yaml` could drop the files of a session that sat idle over a weekend.